**How a Claude Managed Agents session is billed**

Claude Managed Agents charges for a session along two dimensions: the tokens that the session consumes and the time that it spends running. The two amounts are added together.

Tokens carry no special rate. Every token that a session uses is priced at the standard per-model rate in Claude's model pricing, and the prompt caching multipliers work in a session exactly as they do elsewhere.

Session runtime is the second line item. It costs $0.08 USD per session-hour and is metered to the millisecond. The meter follows the session's status:

| Session status | Counts toward runtime? |
| --- | --- |
| `running` | Yes |
| `idle` (waiting for your next message or a tool confirmation) | No |
| `rescheduling` | No |
| `terminated` | No |

Async tools affect which row of the table applies. When a session has async tools, it remains `running` as long as other work is still going on, even if one tool call is waiting for you to answer. Runtime therefore continues to accrue during such a wait.

The code execution tool has its own billing model, based on container-hours. Within Claude Managed Agents, session runtime takes the place of that model, so no separate container-hour charge is added to the runtime charge.

These rates are Anthropic's own. Amazon Bedrock is the one partner-operated cloud platform that offers Claude Managed Agents, and there AWS bills the sessions, so the rates above don't apply.